**Q: I've written a few Claude Code skills and I'm curious how locked down the math-proof solo one is. Which tools does it permit?**

Its frontmatter, the settings block at the top of the skill's SKILL.md in Anthropic's claude-plugins-official repository, contains these three lines:

```
disable-model-invocation: true
disallowed-tools: WebSearch, WebFetch, AskUserQuestion
allowed-tools: Read, Write, Edit, Glob, Grep, Bash(mkdir *), Bash(cp *), Bash(cmp *)
```

WebSearch, WebFetch and AskUserQuestion are disallowed. The allowed list covers the file tools Read, Write, Edit, Glob and Grep, plus exactly three shell command patterns: `mkdir`, `cp` and `cmp`. Those match the jobs `/math-proof:solo` gives the shell, which are creating the run directory, copying a problem file into it, and comparing a problem file with the stored copy.